**Half of my `claude_artifact_commented` events have no comment ID. Is the feed dropping data?**

That is how the field is defined. In this activity from the Compliance API's `GET /v1/compliance/activities`, `claude_artifact_comment_id` is present when the event relates to one specific comment, for example a new comment, an author's edit of a comment, or an existing comment sent to Claude or withdrawn from Claude. It is absent for thread-level actions performed without a comment, such as resolving, reopening or deleting a thread, changing its Claude activation, or a resolve by a Claude session. For the thread, read `claude_artifact_comment_thread_id`, which is also optional and may be null.